Two teammates on a game studio's backend team try the same terminal scan. On Dmitri's Windows PC it stops. Hannah, on a MacBook, asks whether she should try it at all.

The Claude Security plugin's `claude-security` command normally scans inside a Linux-only sandbox. Windows users must add `--no-sandbox`, or the command halts. That flag takes the place of `--provider` and `--model-base-url`, so Dmitri scans his branch's changes like this:

```bash
claude-security --no-sandbox --changes
```

He should know the cost first: with no sandbox, the scan runs in auto mode and has his user account's access.

Hannah's case has no flag. The command is unsupported on macOS, and on WSL 2 as well, so moving Dmitri to WSL 2 wouldn't help. She runs the plugin's scan inside a Claude Code session.